**Test fixtures for a bike rental desk's executor**

Before connecting to the Claude API, a developer wants unit tests for the code that will press keys and scroll in a bike rental desk's booking program. She needs realistic fake calls to feed it.

With the `computer_toolset_20260801` computer use toolset, each call is a `tool_use` block that names a member tool and carries `"toolset_name": "computer"`. This one presses Tab four times:

```json
{
  "type": "tool_use",
  "id": "toolu_01Sb4g7TkY9wLu3pX6zM8eQc",
  "name": "key",
  "toolset_name": "computer",
  "input": { "text": "Tab", "repeat": 4 }
}
```

A scrolling fixture keeps that shape, sets `name` to `scroll`, and swaps the input. Three wheel clicks downward at one point look like this:

```json
{ "coordinate": [500, 400], "scroll_direction": "down", "scroll_amount": 3 }
```

The `input` holds only that member's parameters and has no `action` field.